**Leaving a skill file untouched when the insertion point is missing**

String insertion into a skill's script depends on the file having the expected layout. If the expected text is absent, the Claude Cookbook notebook on custom skills for Claude saves nothing and prints a warning that the file structure may have changed. The decision rests on one check in Python: the position returned by `content.find(...)` must differ from `-1` before the write happens. In this sketch, `end_of_dict` represents the searched string and `addition` the new text.

```python
with open(interpret_file_path) as f:
    content = f.read()

insert_pos = content.find(end_of_dict)
if insert_pos != -1:
    with open(interpret_file_path, "w") as f:
        f.write(content[:insert_pos] + addition + content[insert_pos:])
else:
    print("The file structure may have changed.")
```